**Does `client.models().list(...)` in Rust give me everything? I've been treating its result as the complete list.**

It doesn't. List methods in the Anthropic Rust SDK (in beta) hand back a single page at a time, so code that reads only that result can miss items. To go through every item, chain `auto_pager()` onto the list call. The SDK then requests further pages as your loop needs them, and you don't write any paging logic yourself:

```rust
let mut models = client.models().list(ModelListParams::new()).auto_pager();
while let Some(model) = models.try_next().await? {
    println!("{}", model.id);
}
```

Each `try_next().await?` yields the next model, and the `while let` loop finishes once no items remain.